**The two kinds of content in a Claude Code plugin**

A Claude Code plugin can carry two kinds of content. The first kind runs code on your machine with your user privileges: hooks, monitors, mods, MCP and LSP servers, and executables in the plugin's `bin/` directory. The second kind enters Claude's context as instructions: skills, commands, and agents. Instruction content matters for security too, since it influences what Claude does with the tools it already has. Review both kinds before you install a plugin.